When one RBAC Group should stop having its own installation setting for an organization-owned Plugin, its members can be made to follow either the Plugin's organization-wide setting or whatever their other groups have set. A Claude Enterprise organization gets that fallback by deleting the group's setting through the Plugins API. The group's `rbac_group_` ID goes in the `target` position of `DELETE /v1/organizations/plugins/{plugin_id}/installation_settings/{target}`, the endpoint called Remove Plugin Installation Setting.